Ultra, when reached by upgrading from Claude Max, delivers Claude API credits in two stages. A prorated amount arrives right away, and $200 USD follows in each billing cycle after that. Subscriptions through Google Play are the exception on timing: for them the $200 USD credit comes later, by the subscriber's next renewal at the latest.